In a pull request for a wildfire-risk briefing tool, an engineer proposes a lookup table: old reasoning allowances under some threshold become `low`, bigger ones become `high`. The tool is leaving extended thinking on Claude Opus 4.6, where `budget_tokens` set a manual budget, for adaptive thinking on Claude Opus 5.6.

The table should be dropped, because a budget should not be converted into an effort level. With `thinking: {type: "adaptive"}`, Claude determines how much to think, and `output_config.effort` guides the depth without guaranteeing a token count.

The way to choose is to start from Anthropic's recommended effort levels, run the team's own evaluation briefings at different levels, and compare results. For a hard ceiling, `max_tokens` caps thinking and response text combined, so it must leave room for both. Claude Opus 5.6 returns a 400 error if `budget_tokens` remains in the request.